**Q: Done with my admin tasks in the `ant` CLI. How do I stop the admin profile from being the active one?**

That depends on whether you have another profile. Signing in with the `org:admin` scope to manage a Claude Console organization made the profile you used active, so you undo it in one of two ways.

If another profile exists, reactivate whichever one was active before the sign-in. For `default`:

```bash
ant profile activate default
```

If the admin profile is your only one, there is nothing to switch to, so log out completely:

```bash
ant auth logout --all
```

This revokes the tokens on the server and removes every profile and credential, so the profile you signed in under no longer stays active.